Reading several fields from a Claude Code plugin's `.claude/plugin-name.local.md` file does not require parsing the file again for each one. The frontmatter between the `---` lines can be cached with `FRONTMATTER=$(sed -n '/^---$/,/^---$/{ /^---$/d; p; }' "$SETTINGS_FILE")`, and each field is then pulled from that cache, as in `ENABLED=$(echo "$FRONTMATTER" | grep '^enabled:' | sed 's/enabled: *//')`. Anthropic's plugin-settings skill uses this pattern in the complete example of its parsing-techniques reference, in the branch that runs only if the settings file is present.